**Q: Behind our company gateway, a long Claude Code conversation hit a wall: every message failed with a 413, and even `/compact` did. Other times a turn died with "ZlibError fetching". Has either been worked on?**

Both were addressed in Claude Code 2.1.332 (November 25, 2026). The 413 pattern occurred in long conversations behind a proxy or gateway with a request size limit, where each message and `/compact` failed. The release improved recovery from that state.

The "ZlibError fetching" text appeared when a proxy or gateway cut or damaged a compressed response. In 2.1.332 the error was improved so that the turn ends with a message in plain words. That change concerned the wording of the error, and the turn still ends.